Priya maintains integrations for a logistics firm and has just been handed an email address and API token for the company's Confluence Cloud site. Before building anything, she wants to confirm whose account the credentials belong to. She looks under `/api/v2/`, the newer API, and finds nothing about users.

The endpoint reference of the confluence-api skill, in Anthropic's claude-tag-plugins repository, explains the gap: v2 has no user endpoints yet, so user and group lookups go through v1, which sits under `/rest/api/`. The call she needs returns the authenticated user, and the reference labels it a sanity check:

```
GET ${CONFLUENCE_BASE}/rest/api/user/current
Authorization: Basic <base64(email:api_token)>
Accept: application/json
```

Here `${CONFLUENCE_BASE}` is the site's `/wiki` root, for example `https://your-domain.atlassian.net/wiki`. With curl, the `-u` option builds the Basic header for her.